**Our Claude Console OAuth app is a confidential client. Is a client secret the only credential our authorization server can use for connector sign-up?**

A client secret works, but it's one option among several. For sign-up with Claude from a connector (beta), a confidential client needs some way for your authorization server to authenticate as your app. Besides a secret, that can be client assertions from AWS, Google Cloud, or Kubernetes. Whichever you choose, set up the app's client authentication so that it accepts your authorization server too. That step matters when you reuse the app that already handles signing in with Claude for your product, since the connector's authorization server must also be accepted.